**My teammate and I both say we're "evaluating the app," but I suspect we mean different things. What counts as the app in a Claude eval?**

For a given flow, the app is its entry point: the function, endpoint or script that takes a user input and produces the output that matters. Find that piece of code and make sure everyone involved agrees on it before the eval gets built.

The choice has practical consequences. The entry point is what you read to learn the model, provider, system prompt, tools and output form. It determines what each eval case must carry, and it is what the runner should exercise whenever possible so that real outcomes are measured.